**Claude projects by plan**

A Claude project is a self-contained workspace with its own chat history and knowledge base, where a user uploads documents, provides context, and has focused chats with Claude. All users have projects, but features differ by plan. "Classic" below means the older version of projects, as opposed to the new version in beta.

| Feature | Free | Pro, Max, Ultra | Team, Enterprise |
|---|---|---|---|
| Projects | Yes, maximum of five | Yes | Yes |
| RAG expansion of project knowledge | No | Yes | Yes |
| Sharing with organization members | No | No | Classic projects only |

**Project count.** Someone on a free account can create up to five projects.

**RAG.** Retrieval Augmented Generation is how classic projects on paid plans scale to large amounts of content. As project knowledge nears context limits, Claude enables RAG mode automatically, raising capacity by up to 10x while keeping response quality.

**Sharing.** Only Team and Enterprise users can share a project with other members of their organization, who can then contribute documents, create chats, and collaborate. New-version projects are not shareable.

**The new version (beta).** Pro, Max, and Ultra subscribers are receiving it in stages across chat, Cowork, and Claude Code, with a waitlist for those it hasn't reached. Team and Enterprise plans have the beta as well, and there the owners decide whether it is on.